**`org_parent_join_proposal_created`**

`org_parent_join_proposal_created` is an activity type in the Claude Compliance API that records the creation of an organization parent join proposal. Besides `type`, `actor`, `id`, `created_at`, `organization_id` and `organization_uuid`, it carries two fields of its own: `incoming_organization_uuid` and `incoming_organization_id`. Each is an optional string that may be null. This request filters the activity feed to that type:

```
GET /v1/compliance/activities?activity_types[]=org_parent_join_proposal_created
```